**When a change to `sshTransport` takes effect**

`sshTransport` (Claude Desktop 1.52386.0 or later) selects the SSH client that Claude Desktop uses for SSH remote sessions: the device's OpenSSH client or the app's built-in client. A change to this setting applies to new connections only. A session that is already connected keeps the client it connected with.